It is six o'clock, and Mei, a graduate student, needs to leave the lab. A long export that she started from Claude Code is still running on a remote MCP server, a tool server hosted away from her laptop. She worries that quitting will throw away the job.

If the server is running the call as an MCP task, she can exit. A task on a remote server keeps running after the user exits Claude Code. To get back to it, Mei resumes the same session, which picks the task up again. Two details matter here: the behavior is stated for remote servers, and it is the same session that has to be resumed. MCP tasks were announced by Anthropic on Nov 6, 2026, in public beta for the Claude Code terminal.